A general counsel answers the finance team's question about AI-assisted invoice coding and worries that another team will ask the same thing next quarter and hear something different. Step 6 of the use-case-triage skill, in the ai-governance-legal plugin of Anthropic's claude-for-legal repository, addresses this. The plugin keeps a use case registry, the company's record of which AI uses are approved, conditional or not approved. When a triage produces a classification the registry doesn't yet hold, Claude is told to suggest a new entry. Two cases trigger the suggestion: no match at all, or a near match that revealed a gap. The stated purpose is that "next time the same request comes up, the answer is documented and consistent."